Doubtful times and labels are set aside rather than trusted in the claude-for-manufacturing plugin's consolidated dataset. An event can be counted while its minutes stay out of all minutes totals and the minutes ranking, with that exclusion noted; this follows `end_before_start` or `duration_mismatch`. A skill states no data age or "data as of" from an `as_of` timestamp flagged `future_timestamp`. It displays both values, and avoids an NCR's part label or date when building same-part history or dating a defect, after `ncr_part_differs` or `ncr_dated_before_wo`. All five names are values of the `integrity_flags` column.